Claude for Nonprofits makes two collaboration plans available at nonprofit rates: Team and Enterprise. Anthropic reserves the deepest discounts for nonprofits in low- and middle-income countries. On the Team plan, which covers 2-150 seats, the listed nonprofit standard price is $8 per user per month, while nonprofit access for organizations based in those countries is $3 per user per month. Prices exclude applicable tax and are subject to change at Anthropic's discretion.